An operations manager rolling out Claude to a warehouse office hears a colleague claim that speaking to Claude is a looser channel than typing, where the usual rules stop applying. The manager wants to know whether that is true before telling staff they can talk to Claude out loud. It is not. In Claude's voice mode, the feature that lets people hold spoken conversations with Claude on mobile, desktop and the web, Anthropic's usage policy remains fully enforced. All the standard systems for detecting model misuse and enforcing the policy actively monitor voice interactions. The manager can tell staff plainly that asking a question aloud is subject to Anthropic's usage policy, and that switching from text to speech does not switch off misuse detection.